**Where Claude's voice mode is available**

Voice mode, the spoken-conversation feature of the Claude apps, is offered on every plan: Free, Pro, Max, Ultra, Team, and Enterprise. It runs on Claude Mobile for iOS and Android, on Claude Desktop, and on the web. Although all of these platforms support it, voice mode is built to work best from a phone. Talking with Claude from an Apple Watch is possible as well.